# Exercise: counting down from 18 adaptive thinking models to 7

**Problem.** The Claude API lists 18 models for adaptive thinking in the Messages API. (Under adaptive thinking, Claude judges each request separately and chooses whether to reason and at what length.) Work out how many models remain on Microsoft Foundry (hosted on Anthropic) and then on Microsoft Foundry (hosted on Azure).

**Step 1: remove Claude Mythos Preview.** It appears on the Claude API list, but neither Foundry option includes it, and neither does Claude Models on Google Cloud (Google managed). 18 − 1 = 17. This is the total for Anthropic-hosted Foundry. Google-managed Google Cloud has the identical 17, which span five families: Fable, Mythos, Opus, Sonnet, and Haiku.

**Step 2: remove the Fable and Mythos families.** Azure-hosted Foundry lists none of their models for adaptive thinking. Within Foundry, they show up only when Anthropic is the host. Each family has three versions among the 17, so 17 − 6 = 11.

**Step 3: remove three Opus versions.** Claude Opus 5.6, Claude Opus 4.7, and Claude Opus 4.6 are missing from the Azure-hosted list. 11 − 3 = 8.

**Step 4: remove one Sonnet version.** Azure hosting keeps Claude Sonnet 5.6, Claude Sonnet 5.5, and Claude Sonnet 5, along with Claude Haiku 5.5, but leaves out Claude Sonnet 4.6. 8 − 1 = 7.

**Answer.** Anthropic-hosted Foundry has 17 and Azure-hosted Foundry has 7: Claude Opus 5.5, Claude Opus 5, Claude Opus 4.8, Claude Sonnet 5.6, Claude Sonnet 5.5, Claude Sonnet 5, and Claude Haiku 5.5. Every step only subtracted models, so these same seven are the ones that support adaptive thinking on both Foundry hosting options.